**Renewing tokens without asking a linked customer each time**

A back end that wants to renew a customer's access token on its own needs a refresh token, and a customer who linked earlier through Linked billing (beta) may not have granted one. The customer has to repeat the original approval, with their existing user profile, while the app asks for `billing:attribution offline_access`. The code exchange then returns a new connection ID, which replaces the one on file. Before any of this, the developer enables the setting that permits the scope: **Offline access**, on the **Permissions** tab of the app in the Claude Console.